**Withdrawing a tool during a Ruby tool loop**

When a tool should no longer be executed, for example because a calendar was disconnected, the Anthropic Ruby SDK's beta tool runner (`client.beta.messages.tool_runner`) can stop running it at once. Even a call already present in the current message is answered with the "not found" error result. The withdrawal lasts until `#add_tools` receives the tool again, and with server tools its only effect is to inform the model. Under the `inline-tools-2026-09-15` beta, pass tool objects or names such as `"find_free_slots"` to `#remove_tools`:

```ruby
runner.remove_tools(find_free_slots) if calendar.just_disconnected?
```